**Before I build a dashboard that logs every agent step and its consumption: does Claude Managed Agents already show this somewhere?**

Check the Claude Console first. It has a session viewer for seeing what an agent did during a Claude Managed Agents session. Alongside it, per-session usage totals show what the agent used.

The two answer separate questions. When a session produced an odd result, the session viewer is where you look at the agent's actions. When you want to compare how much two sessions consumed, read each one's usage totals. Try both on a few real sessions, then decide what a custom dashboard would still need to add.